Bling MCP, a Claude marketplace plugin that connects a Bling ERP account to Claude, includes a capability area titled Invoicing & Fiscal (NF-e). With it, users can verify the status of tax documents, check pending NF-e invoices and monitor fiscal compliance. Three of its tools refer to NF-e invoices by name:

```
generateSalesOrderNfe
authorizeNfe
getNfe
```